# Worked example: reading one Claude Academy enrollment

An administrator at a Claude Enterprise organization calls the Claude API's `GET /v1/organizations/academy/enrollments` with a `read:academy` Admin API key. (Claude Console organizations and those with HIPAA readiness enabled have no access.) Suppose one item in the `data` array looks like this:

```json
{
  "id": "acen_01HXYZABCDEFGH",
  "actor": {
    "email_address": "user@example.com",
    "type": "user_actor",
    "user_id": "user_01WxYzAbCdEfGhJkMnPqRsTu"
  },
  "badge_issued_at": null,
  "course_id": "acco_tk9do23ky8ac",
  "course_title": "Claude Code 101",
  "created_at": "2026-12-03T16:20:00Z",
  "status": { "type": "in_progress" },
  "type": "academy_enrollment",
  "updated_at": "2026-12-05T09:12:00Z"
}
```

All nine fields of an `AcademyEnrollment` are present. The `type` value `academy_enrollment` and the `acen_` prefix on `id` identify the kind of object, while `actor`, `course_id` and `course_title` say who is taking which course.

*When did the member sign up?* `created_at` records the first enrollment, here December 3, 2026 at 16:20 UTC.

*How far along are they?* A status type of `in_progress` means that the member has started a lesson. The alternatives are `enrolled`, `completed` and `withdrawn`, and any type outside these four counts as not completed.

*Is there a badge?* No. `badge_issued_at` stays null while the member has no badge for the course, and it holds the issue time in RFC 3339 format once there is one.

*What happened on December 5?* The record does not say directly. `updated_at` takes the most recent of several events: Claude Academy recording the enrollment, the last change to `status` or `badge_issued_at`, and the member moving the enrollment to this organization. A change of status to `in_progress` would explain the date, and so would a move.